What happens when a Claude Messages API call says nothing about token spending? The model runs at its own default level, and the behavior is identical to a request that names that default outright. To pick a level on purpose, add an `effort` key inside `output_config`. This Python example asks Claude Opus 5.6 for `medium`:

```python
response = client.messages.create(
    model="claude-opus-5-6",
    max_tokens=4096,
    messages=[{"role": "user", "content": "Review this database schema"}],
    output_config={"effort": "medium"},
)
```

That request field, written `output_config.effort`, is how the Messages API exposes the effort parameter.